**`/law-student:legal-writing [path-or-paste]`**

`/law-student:legal-writing [path-or-paste]` is the strictest of the learning-mode skills, those built not to give answers or write for the student, in the Law Student Plugin from Anthropic's claude-for-legal repository. It reads any draft, gives structural feedback and says what is weak, but it never rewrites. Asking for a rewrite returns a polite refusal along with an offer of more specific structural feedback. The README states: "This is a feature."

```
/law-student:legal-writing [path-or-paste]
```